**Q: Checking my understanding of the claude-for-manufacturing intake form: if an RFQ goes stale, it's still undecided, correct?**

Correct. In Anthropic's claude-for-manufacturing plugin, the intake form contract treats a stale inquiry, one that has gone quiet while waiting on the customer, as still `open` for decision purposes. Its `bid_decision_state`, the field recording whether a human has ruled on the bid, is still `draft`. Staleness is recorded in a separate field, `inquiry_state`, which describes where the inquiry is in its own life and says nothing about the decision. Only an estimator moves the recommendation out of `draft` to `confirmed` or `declined`.